A statement such as "web fetch is not supported on Vertex AI" applies to only one of the two ways that Anthropic's docs describe Claude on Google Cloud. It covers Claude on Vertex AI, which the docs name "Claude Models on Google Cloud (Google managed)". A second offering with a nearly identical name is documented on its own, with separate availability information. A developer using that one should look for "Claude Models on Google Cloud (Anthropic managed)" and not borrow the Vertex AI feature list.